Before signing off on a launch, the engineering manager of a bicycle-repair booking app asks a developer two things. She wants to know how mature the feature behind the company's own storage bucket is, and which terms cover it. The developer assumed there was a separate contract to find.

The feature is Enterprise Frontier Safeguards (EFS) on Claude Platform, which a workspace can use with customer-owned storage. EFS is in beta, and the launch notes should say so. It is available under the organization's agreement with Anthropic. Examples of such an agreement are the Internal use only terms, the Commercial Terms of Service (anthropic.com/legal/commercial-terms) and the Service Specific Terms (anthropic.com/legal/service-specific-terms). The developer can tell the manager that EFS is a beta feature and point her to the agreement that the company holds with Anthropic.